Priya works in accounts payable at a company that runs Claude Desktop as a third-party (3P) deployment. For a while she saw a greyed-out Code tab that she couldn't use. One morning it was gone, and she asked IT whether her install was broken.

Her install was fine. Her administrator had disabled Code for the deployment, and Claude Desktop v1.28929.0, released on 2026-08-11, changed how the app presents that state. Before that version, a disabled Code tab remained visible but greyed out. From v1.28929.0, the tab is hidden entirely when an administrator has disabled Code. In a 3P deployment on that version or later, a support technician who hears of a missing Code tab should first check whether an administrator has turned Code off.